**`GET /v1/models` and `GET /v1/models/{model_id}`**

`GET /v1/models` is the List Models endpoint in the Claude API beta reference, and it lists the available models. `GET /v1/models/{model_id}` is the Get a Model endpoint, which gets one specific model, identified by the `model_id` segment of the path. Both use the GET method.

```
GET /v1/models
GET /v1/models/{model_id}
```